Argument order is easy to mix up when a file no longer belongs on a Managed Agents session. Adding and listing resources in the Anthropic Java SDK put the session ID first, but detaching leads with the resource ID. The session ID moves into a parameter object instead, `ResourceDeleteParams` from `com.anthropic.models.beta.sessions.resources`, and the beta call that performs the detach is `client.beta().sessions().resources().delete(...)`.

```java
var deleteParams = ResourceDeleteParams.builder()
    .sessionId(session.id())
    .build();

client.beta().sessions().resources().delete(resource.id(), deleteParams);
```